An onboarding checklist for a marathon-training app's engineers needs one sample command that shows network tracing, and the author is unsure where in the line the tracing option should go.

Anthropic's own example for the `ant` CLI is the safe one to copy:

```bash
ant --debug beta:agents list
```

It reads left to right in four parts. `ant` is the program. `--debug`, a global flag, comes directly after it. `beta:agents` is the resource, with a prefix that marks agents as a beta resource, and `list` is the action. The command lists agents and also prints the exact HTTP request and response, headers and body included, to stderr with API keys redacted. Since `--debug` can be added to any command, new engineers can reuse the pattern, for example as `ant --debug models list`.